**What Anthropic offers for in-house, law firm, and compliance work**

In-house legal work, law firm work, and compliance work are the three areas that Anthropic names when it describes its tools for legal teams. To serve them there are pre-built agent roles, partner apps based on MCP (the Model Context Protocol), plugins, and connectors. Anthropic's guide "Claude for the legal industry" refers to this whole range as the Claude ecosystem for legal.